**Which knob controls how frequently self-hosted Claude Managed Agents queries the database for streamed session events, and what do I trade by raising it?**

That is `store.event_poll_interval` (`CMA_STORE__EVENT_POLL_INTERVAL`), available with `store.backend: postgres`. It sets how often each server asks the database for the newest events in the sessions that its clients are currently streaming. The default is `25ms`.

The trade-off is delay across servers. When a different server records an event, that event waits at most roughly one interval before it reaches the stream. A longer interval means less frequent polling and a longer possible wait:

```yaml
store:
  backend: postgres
  event_poll_interval: 100ms
```